**Q: Just cloned anthropics/claude-agent-sdk-demos. How do I start the simple chat demo, and which address do I open?**

Change into the Simple Chat App directory, install the dependencies and run the dev script:

```bash
cd simple-chatapp
npm install
npm run dev
```

The single `npm run dev` command starts two servers: the backend on http://localhost:3001 and the Vite dev server, which serves the React frontend, on http://localhost:5173. Open http://localhost:5173 in your browser to use the app. The README lists two prerequisites: Node.js 18+ and Claude Agent SDK credentials, which you supply by setting the `ANTHROPIC_API_KEY` environment variable.